# Exercise: supply a token provider to the Anthropic Python SDK

**Task.** Call the Claude API from Azure with a managed identity through Workload Identity Federation. The same code must run on Azure Functions and on a VM. At runtime a Microsoft Entra token is fetched, exchanged at `POST /v1/oauth/token` for an Anthropic access token, and used for Claude requests.

**Hint.** You write only the fetch. Given a token provider, the SDK performs the exchange and refresh loop and calls the provider again at each refresh.

**Solution.** `<APP_ID>` is the client ID of the app registration representing the Claude API audience.

```python
import os

import anthropic
import requests
from anthropic import WorkloadIdentityCredentials

AUDIENCE = "api://<APP_ID>"


def fetch_entra_token() -> str:
    if endpoint := os.environ.get("IDENTITY_ENDPOINT"):
        response = requests.get(
            endpoint,
            headers={"X-IDENTITY-HEADER": os.environ["IDENTITY_HEADER"]},
            params={"api-version": "2019-08-01", "resource": AUDIENCE},
            timeout=5,
        )
    else:
        response = requests.get(
            "http://169.254.169.254/metadata/identity/oauth2/token",
            headers={"Metadata": "true"},
            params={"api-version": "2018-02-01", "resource": AUDIENCE},
            timeout=5,
        )
    response.raise_for_status()
    return response.json()["access_token"]


client = anthropic.Anthropic(
    credentials=WorkloadIdentityCredentials(
        identity_token_provider=fetch_entra_token,
        federation_rule_id=os.environ["ANTHROPIC_FEDERATION_RULE_ID"],
        organization_id=os.environ["ANTHROPIC_ORGANIZATION_ID"],
        service_account_id=os.environ["ANTHROPIC_SERVICE_ACCOUNT_ID"],
        workspace_id=os.environ.get("ANTHROPIC_WORKSPACE_ID"),
    ),
)

message = client.messages.create(
    model="claude-opus-5-6",
    max_tokens=1024,
    messages=[{"role": "user", "content": "Hello from Azure"}],
)
```

**Marking notes.** The first branch serves App Service, Functions and Container Apps. The second calls the Azure Instance Metadata Service on VMs and VM Scale Sets. The function is passed without parentheses. With several user-assigned identities, add `client_id=<IDENTITY_CLIENT_ID>` to the request params to choose one.

**Extension.** Name the equivalent of `identity_token_provider` in the other Anthropic SDKs. The answers are `identityTokenProvider` (TypeScript), `identityProvider` (PHP), `IdentityTokenProvider` (C#), `option.WithFederationTokenProvider()` (Go), `IdentityTokenConfig` (Java) and `.identity_token()` (Rust).